Deleting a user's account, or their departure from the organization, does not hide what they attested on the claude.ai Security posture page. Their user ID and the email address they had at that moment remain readable, along with the request's user agent and IP address. These values are stored on each attestation activity that a person caused in the Compliance API Activity Feed. Reading them takes any key covering the organization with either `read:org_audit` or `read:compliance_activities`.